**Which models can run with thinking off on the Claude API, and is the list the same on the cloud platforms?**

Ten models support turning off thinking (answering with no reasoning first) through the Messages API on the Claude API: Claude Opus 5, Opus 4.8, Opus 4.7, Opus 4.6, Opus 4.5, Sonnet 5.5, Sonnet 5, Sonnet 4.6, Haiku 5.5 and Haiku 4.5.

That list also holds on Amazon Bedrock (bedrock-runtime), Claude Platform on AWS, Claude Models on Google Cloud (both Anthropic managed and Google managed) and Microsoft Foundry (hosted on Anthropic). Amazon Bedrock as distinct from bedrock-runtime, and Microsoft Foundry (hosted on Azure), have shorter lists.

Claude Opus 5 and Haiku 5.5 take `disabled`, and Sonnet 5.5 takes `between_tools`, all at `high` effort or lower.